**Is "Build faster with Claude on Google Cloud" an Anthropic-only thing, or is Google involved too?**

Both companies are behind it. "Build faster with Claude on Google Cloud" is a webinar series from Anthropic and Google Cloud together. It is a technical series, and its intended audience is developers who want to move from prototype to production. A developer who has a working Claude prototype and wants to turn it into a production application on Google Cloud is the kind of attendee the two companies built it for. The series is listed among the webinar series on claude.com, alongside others such as "Claude in Production: Executive Briefings", which is aimed at technology and security leaders.